The customize skill in Anthropic's litigation-legal plugin (claude-for-legal repository) gives Claude a fixed sequence for editing a user's practice profile. Claude shows the current value, asks for the new value, explains what changes downstream, confirms, and writes the result to the config. One of the skill's guardrails limits the scope of this work: "One change at a time. Don't re-ask the whole interview." The interview meant here is the plugin's cold-start setup interview.